**Migration note: moving a support chat from Claude Haiku 4.5 to Claude Haiku 5.5**

A multi-turn support chat on the Claude API sends Claude's thinking blocks, the blocks that carry its reasoning, back with each request. The history code can stay as it is for this upgrade. The model settles which returned blocks remain in the context, and the application never has to prune them. The default is what changes.

**Before.** Claude Haiku 4.5 holds on to thinking for the turn in progress only. Earlier blocks are stripped as soon as a user message other than a tool result arrives. Claude Sonnet 4.5, Claude Opus 4.1, Claude Opus 4 and Claude Sonnet 4 do the same on platforms that still serve them. Stripped thinking takes no room in the context window and is not billed.

**After.** Claude Haiku 5.5 retains thinking from every earlier turn. It shares this default with:

- Claude Fable 5.2, 5.1 and 5
- Claude Mythos 5.2, 5.1 and 5, and Claude Mythos Preview
- Claude Opus 5.6, 5.5, 5, 4.8, 4.7, 4.6 and 4.5
- Claude Sonnet 5.6, 5.5, 5 and 4.6

**What to expect.** Reasoning from earlier turns now occupies the context window and is charged as input. It still doesn't count toward `max_tokens`: thinking from earlier turns stays outside that limit on both kinds of model.

In exchange, retained blocks allow prompt cache hits across the whole conversation, and keeping them has no negative effect on model performance. The cost to plan for is window space, since a long chat carries its earlier thinking along with it.